**True or false: four claims about streaming the Claude Messages API**

The first three claims are tested against Anthropic's sample stream in which `claude-opus-5-6` uses the web search tool to look up New York weather.

**"A response that involves a tool always ends with `stop_reason` `"tool_use"`."** False. The web search sample ends with `"end_turn"` in its `message_delta` event, and the search call, its results and the final answer all fall inside one `message_start` and `message_stop` pair. The value `"tool_use"` closes a different sample, where `claude-opus-5` calls a custom `get_weather` tool.

**"The search query is readable as soon as the call block opens."** False. The `content_block_start` event of the `server_tool_use` block shows `"input":{}`. The query comes afterward in `input_json_delta` deltas. One `partial_json` piece is empty, and another is the broken fragment `"C to"`. Only the concatenation, `{"query": "weather NYC today"}`, is complete JSON.

**"The stream reports how many searches ran."** True, near the end. The `message_delta` event holds `usage.server_tool_use.web_search_requests`, equal to 1 here. Code that looks in `message_start` finds a `usage` object without any `server_tool_use` field.

**"One continuation request suits every model after an interrupted stream."** False. For Claude 4.5 and earlier, the new request puts the saved partial response at the beginning of a new assistant message, and streaming it returns the rest. From Claude 4.6 on, which covers `claude-opus-5-6`, the partial response belongs in a user message that tells the model to continue. A stream with structured outputs or strict tools is not continued at all: discard the output and resend the request.